**Upstream inputs to `/policy-redraft`**

The `/policy-redraft` skill in the regulatory-legal plugin of Anthropic's claude-for-legal repository draws on two other skills. `policy-diff` supplies the per-requirement gap analysis, and `gap-surfacer` supplies the gap tracker. The skill tells Claude to carry their source tags, which are provenance labels such as `[Federal Register]` or `[user provided]`, and their `[verify]` flags through into the redraft.